Cache-versus-delete is the standard example of mutually exclusive savings ceilings in Claude API cost work. A document inlined in the prompt can be repriced through prompt caching, which bills it at the model's cache-read rate, or it can be removed from the prompt as an input-hygiene change. Both options claim the same input tokens. Each has its own ceiling, meaning its maximum possible saving, but the two figures cannot be summed, because the sum would count that document's spend twice.